**`policyAttestations` is empty, and another one says `unspecified`**

*Java SDK. I'm auditing which customers we marked as EFS eligible. One profile has empty `policyAttestations`; another has type `unspecified`. Are both unmarked?*

Neither result shows that. To look for an Enterprise Frontier Safeguards (EFS) eligibility mark, retrieve the user profile with this beta:

```
platform-efs-attestation-2026-11-05
```

Then read `policy_attestations`, named `policyAttestations` in Java and PHP and `PolicyAttestations` in C# and Go. Without that beta the field might be empty, so the response can't confirm a mark. If your audit omitted the beta, rerun it for the first profile.

The second profile is marked. A mark made in the Claude Console might have the type `unspecified`, and it still counts.